Understanding how Claude is being adopted is the stated purpose, while judging an individual's performance and making employment decisions are uses that Anthropic rules out. According to Anthropic, the tool was not designed for either of those and should not be applied to them. The tool in question is smart reports, which Enterprise admins run on a chosen team's Claude usage and which entered beta on September 10, 2026.